**Decision guide: deleting a user profile when the end customer leaves or stays**

On Claude Platform, each end customer's inference requests can carry the `uprof_` ID of their user profile. The steps before `DELETE /v1/user_profiles/{id}` depend on two questions.

*Is the end customer leaving?* If so, stop attaching the profile's ID to their requests first. Delete the profile second.

*Is the end customer staying after asking you to erase their data?* Then the profile gets replaced. Create a new user profile, move their requests onto the new ID, and delete the old profile last. If you offer this customer zero data retention (ZDR), read the rules for replacing a user profile before you start.

*Is the profile attached to a workspace?* Answer this before switching IDs or deleting, in either case. The API returns a `400` on the delete as long as an attached workspace remains unarchived, so every such workspace has to be archived first. The Admin API can do that if you have admin access, and so can the Claude Console.

An attached workspace adds a step for a customer who stays. The user profile attached to a workspace is fixed, and files and other data can't be moved from one workspace to another. Set up a new workspace for the new profile and send the customer's requests there. Only after that do you archive the old workspace and delete the old profile.